Osei ships a command-line tool for managing agents' stored secrets, and his users are split across Anthropic's own API, AWS and Google Cloud. He keeps three full copies of the request code and wonders how much could be shared.

Most of it can. The Update a Credential requests for the Claude API, Claude Platform on AWS and Google Cloud (Anthropic managed) all edit a vault credential with the same three headers, including the beta header, and the same JSON body:

```bash
-H 'Content-Type: application/json' \
-H 'anthropic-version: 2026-10-21' \
-H 'anthropic-beta: managed-agents-2026-04-01' \
-d '{"display_name": "Example credential", "metadata": {"environment": "production"}}'
```

Three things vary: the URL, the authentication and how the workspace is given. The Claude API uses a Bearer API key, AWS uses SigV4 signing plus an `anthropic-workspace-id` header, and Google Cloud uses a Google access token with the workspace in the path.